A support-desk manager at a software company wants the policy on his team's Zoom Phone shared line group managed from code, and his engineer finds five endpoints, some using the abbreviation SLG for shared line group. The granular scopes reference in the Zoom plugin for Claude (`partner-built/zoom-plugin` in anthropics/knowledge-work-plugins), which maps Zoom API endpoints to OAuth scopes, covers them with four actions on one resource:

```
Add a policy setting to a shared line group:  phone:write:shared_line_group_policy
Get a shared line group policy:               phone:read:shared_line_group_policy
Update a shared line group policy:            phone:update:shared_line_group_policy
Update an SLG policy setting:                 phone:update:shared_line_group_policy
Delete an SLG policy setting:                 phone:delete:shared_line_group_policy
```

Each scope ends in `:admin` or `:master`, as in `phone:read:shared_line_group_policy:admin`. The two update endpoints share a scope, so one update scope serves for changing either the policy or an individual SLG policy setting.